For a quarterly review, an operations analyst at a retailer loops over ninety dates, makes one request per day, and stitches the results into a single sheet showing how much each connected tool was used in Claude.

Rollup mode of the Claude API's Get Connector Usage endpoint removes the loop. Sending the optional `starting_date` parameter enables it, and the response holds one row per entity aggregated over the whole date range instead of a single day:

```
GET /v1/organizations/analytics/connectors?starting_date=2026-01-01&ending_date=2026-04-01
```

`starting_date` is a UTC date in YYYY-MM-DD format, is inclusive, and can be no earlier than 2026-01-01. `ending_date` is exclusive, so this range ends on March 31. She must drop `date` from the request, because it cannot be combined with `starting_date`. The endpoint requires a Claude Enterprise plan and an API key with the `read:analytics` scope.